While drafting a hardware distributor's new device profile, Beatriz copies lines from a template that a colleague wrote long ago. One line insists that the desktop app do its work inside a full virtual machine, and she wonders whether to keep it.

That line is the Claude Desktop managed configuration key `requireCoworkFullVmSandbox`, described as "Require full VM sandbox". It was listed as deprecated under v1.3036.0 (2026-04-16), the release entry that also recorded the baseline set of keys. It was not among those baseline keys and appeared only in the deprecated list.

Beatriz therefore treats it as a leftover and leaves it out of the new plist and registry entries that she deploys through MDM (device management). A similarly prefixed key in the template, `coworkEgressAllowedHosts` (allowed egress hosts), was part of the baseline, so she keeps it.